**Q: How does the merger-model skill lay out where the deal money comes from and where it goes?**

That is the job of the sources and uses table, Step 3 of the merger-model skill in the investment-banking plugin of anthropics/financial-services, Anthropic's GitHub repository. The sources side lists three ways of funding the deal: new debt, cash on hand and new equity issued. The uses side lists four items the money pays for: the equity purchase price, refinancing of target debt, transaction fees and financing fees. Each item has a dollar column beside it, and each side of the table ends with its own total.